Late in the evening, a junior banker sees that assets in his forecast no longer equal liabilities plus equity in some years. He has other issues to fix too and wonders which comes first.

The audit-xls skill, from the earnings-reviewer plugin in Anthropic's anthropics/financial-services repository, puts the imbalance first. If the balance sheet doesn't balance, it tells Claude to quantify the gap per period and trace where it breaks, because "nothing else matters until this is fixed."

He needs model scope, the whole-workbook audit, since the balance sheet checks run only there. They test three things:

- Total Assets = Total Liabilities + Equity, in every period.
- Retained earnings (RE) roll forward as Prior RE + Net Income − Dividends = Current RE.
- Goodwill and intangibles flow from the acquisition assumptions, if the model covers M&A (mergers and acquisitions).